A redirect URI is the address that the browser returns to after a Sign in with Claude (beta) sign-in. Register every one that you need before you publish the OAuth app, and settle on the homepage's final hostname at the same time. Changing these later can start a review and limit who can sign in. A redirect URI added later must also be on a proven domain, one that you've shown you control, apart from exemptions such as `localhost`.